**Default thinking preservation, by model family**

Preservation of thinking blocks by default applies to Claude Opus 4.5 and later Opus models, Claude Sonnet 4.6 and later Sonnet models, Claude Haiku 5.5, and every Claude Fable and Claude Mythos model. On these, user content that is not a tool result leaves prior thinking blocks in the cached prefix, and the prompt cache stays valid. Other Claude models react differently to that content: the cache is invalidated and all previous thinking blocks are stripped from context.